Every Friday, a robotics startup emails usage tips to its firmware team, and the recipient list is a text file that someone forgets to update. The developer would rather read the addresses from the team as it exists in Claude Enterprise.

That team is a group, and the Anthropic Python SDK can read its membership through the Admin API. The method is in the beta namespace and takes the group's `rbac_group_`-prefixed ID:

```python
import anthropic

client = anthropic.Anthropic()

members = client.beta.organization.rbac_groups.members.list(
    "rbac_group_01UvWxYzAbCdEfGhIjKlMn", limit=100
)

for member in members:
    print(member.user_id, member.email)
```

Each entry has a `user_id` and an `email`, which is all the mailer needs. Since nothing is modified, an Enterprise Admin API key with `read:rbac_groups` is enough. Results come oldest first and include only current members of the enterprise's organizations. Claude Console organizations don't have groups.